**Does dynamic filtering need a beta header or the code execution tool?**

*Since Claude runs code to filter web search results, I assume I must add `code_execution` to my tools and send some beta flag. Which header is it?*

Neither is needed. Dynamic filtering, in which Claude writes and executes code to filter search results before they reach the context window, is built into the Claude API's web tool versions dated `_20260209` or later. It activates automatically on Claude 4.6 and later models, including Fable and Mythos. This is enough:

```json
{
  "tools": [
    { "type": "web_search_20260318", "name": "web_search" },
    { "type": "web_fetch_20260318", "name": "web_fetch" }
  ]
}
```

A separate code execution declaration is for applications that need code execution for their own purposes, such as data analysis.